A researcher running a robotics lab wants colleagues in a session to see a simulation rendered by her software instead of a webcam picture. She needs to know which lifecycle events her code must handle.

In the Zoom Video SDK for Windows, the virtual video source interface is `IZoomVideoSDKVideoSource`, and it has five callbacks:

```cpp
virtual void onInitialize(IZoomVideoSDKVideoSender* sender,
                         IVideoSDKVector<VideoSourceCapability>* supportCapList,
                         VideoSourceCapability& suggestCap) = 0;
virtual void onPropertyChange(IVideoSDKVector<VideoSourceCapability>* supportCapList,
                             VideoSourceCapability suggestCap) = 0;
virtual void onStartSend() = 0;
virtual void onStopSend() = 0;
virtual void onUninitialized() = 0;
```

`onInitialize` supplies the sender she pushes frames through, a list of supported `VideoSourceCapability` values and a suggested one. `onPropertyChange` passes the list and suggestion again, with `suggestCap` by value there and by reference in `onInitialize`. The remaining three take no arguments. The partner-built Zoom plugin's Windows reference lists them.